**Q: Our holdings come from Addepar, which carries some alternative investments. Those go on the "Alts held away" line in `/pre-meeting`, don't they?**

No, they stay in Holdings. Under the `/pre-meeting` template in Anthropic's Claude for Financial Advisors plugin, a platform whose holdings the document already reads, such as Addepar, doesn't count as an alts read. "Alts held away" reports what an alts (alternative investments) platform returns: the number of positions, the platform's own total where it gave one, and upcoming capital calls. It notes these aren't included in AUM (assets under management) or drift, and points to the `/alts-brief` skill. A failed check reads "not checked — run /alts-brief if the household holds alts". When no alts platform was read, the line is omitted entirely.